**Q: Where does Anthropic's Prior Authorization Review Skill get its rules for recommending approval or denial?**

The rules sit in one file, the Prior Authorization Decision Rubric, at `plugins/healthcare/skills/prior-auth/references/rubric.md` in the anthropics/healthcare GitHub repository. The skill is a Claude Code skill that helps health insurance payers review prior authorization requests, and the rubric defines how it generates APPROVE, PENDING or DENY recommendations. The file opens with an instruction to Claude: "Before making any decision, always read this file first to understand the current policy." The decision logic in it is configurable, so the current policy is whatever the file says. Every recommendation is a draft that appropriate professionals must review and confirm before it becomes final.